**Is my HTTP 429 backoff enough now that two models are involved?**

*Our client retries on 429 and has done so for years. We just added the advisor tool. Covered?*

Only for the executor. With the advisor tool (beta) on the Claude Messages API, throttling appears in two different places. If the executor, the model named on the request, is rate-limited, the entire request fails with HTTP 429 and your backoff triggers. If the advisor model is rate-limited, the request goes through and the `advisor_tool_result` block holds an error with `error_code: "too_many_requests"`, which a status-code check never sees.

Advisor calls also draw on the same per-model rate-limit bucket as direct calls to that model. With `claude-opus-5-6` advising, your direct `claude-opus-5-6` traffic and the consultations share one bucket.